One developer on a research computing team moved her configuration folder away from its usual place years ago. Another uses an environment variable to point npm at a different settings file. Their administrator asks whether the stock Claude Code blocks still catch these customized setups.

They do not. In the HIPAA settings example from the anthropics/claude-code repository, the denies, meaning the entries that block access to paths and credentials, match exact names. The README names what `settings-hipaa.json` leaves uncovered as shipped:

- a relocated `XDG_CONFIG_HOME`
- npm's `npm_config_` variables
- pointer variables such as `NPM_CONFIG_USERCONFIG` or `NETRC`

The organization has to cover the spellings its developers use. The administrator surveys the team, then extends `permissions.deny`, `sandbox.filesystem.denyWrite` and `sandbox.credentials` with the names in use, adding an `Edit` rule for each credential path.